The build-guide skill in Anthropic's legal-clinic plugin tells Claude to go through the guide checklist at the start of the interview with the supervising attorney. Doing so lets the supervisor know what is coming and flag which items they already hold strong views on versus those they want to think through. Any item the supervisor waves off is skipped and recorded in the guide as "not specified — skill uses defaults."